# Incident write-up: report sessions rejected after an environment switch

**Summary.** A report-building agent on Claude Managed Agents (beta, Claude API, Python SDK) was pointed at a self-hosted environment, where our own worker process runs the tool calls. Every new session was rejected with a 400 error.

**What we saw.**

```text
Environment env_... is a self-hosted environment. `resources` are not supported with self-hosted environments.
```

**Cause.** Each session attached a `memory_store` and a `file`. Because the message mentions only `resources` and names no type, we first suspected the memory store. The `file` was at fault: self-hosted environments accept `memory_store` alone, and either a `file` or a `github_repository` resource produces this error.

**Fix.** We dropped the `file` resource, kept the memory store, and delivered the input by staging files for the session. We then sent the task again:

```python
client.beta.sessions.events.send(
    session.id,
    events=[
        {
            "type": "user.message",
            "content": [
                {"type": "text", "text": "Build this week's report."},
            ],
        },
    ],
)
```

The session event stream let us follow the agent in real time while it worked.

**Follow-up items.**

1. Audit scheduled deployments that target this environment. The same resource rule covers them.
2. Choose a route to the private MCP server that holds the report data. A self-hosted session can use tunneled or public MCP servers. For this private server, we can either use an MCP tunnel, which controls how Anthropic reaches servers in our network, or skip the tunnel by wrapping the server as custom tools that our worker serves. Self-hosting plus a tunnel is the combination for keeping both execution and tool access inside our boundary.